**Q: What tools does Enrichr MCP Server expose? Exact names, please.**

The Claude marketplace listing for Enrichr MCP Server names two tools:

```
enrichr_analysis
suggest_libraries
```

Both `enrichr_analysis` and `suggest_libraries` belong to the Model Context Protocol (MCP) server made by Tianqi Tang, which provides gene set enrichment analysis using the Enrichr API. The server as a whole supports all available Enrichr gene set libraries, can query multiple libraries simultaneously, and returns only statistically significant results (adjusted p < 0.05) for LLM tools to interpret.